Telling an agent something new in the middle of a slow custom tool call, such as asking for a release note during a deploy, is possible in a Claude Managed Agents session that uses async tools. The client wraps its words in a text block and posts them to the session. The Python method in this beta is `client.beta.sessions.events.send`, and the event type is `user.message`.

```python
client.beta.sessions.events.send(
    session_id,
    events=[
        {
            "type": "user.message",
            "content": [
                {"type": "text", "text": "While that runs, draft the release note."}
            ],
        }
    ],
)
```